MCP connections that an organization has not sanctioned can be spotted in its Claude usage data. Each one can also be linked to an owner who is accountable for it and then pushed toward remediation. The integration that handles these steps is Surf AI, and its input is the Claude usage it reads from the Claude Compliance API. Claude Enterprise organizations switch that API on from Organization settings > API, where the toggle is limited to the Primary Owner.